**Access to self-hosted Claude Managed Agents**

Self-hosted Claude Managed Agents is available on request, and the request goes to your Anthropic account team. The same team handles requests to download the release archive, the `.tar.gz` file from which the Docker Compose stack is started. If you belong to a Claude Console organization that already has access, sign in to the Claude Console at https://platform.claude.com and switch to that organization.